**Q: Asked Claude in an incognito chat to run a script and give me a spreadsheet file. It didn't do either. Why not?**

The incognito chat is the reason. If you have the unified Claude experience, meaning chat and Cowork are combined and your message box shows no separate Chat and Cowork options, Claude can't create files or run code in incognito chats. Your request needed both: running the script is code execution, and the spreadsheet is a created file.

Describe the same task in a regular conversation instead. In the unified experience, it starts as a chat and moves to the cloud when it needs to run code or work with files.